**A pairing conversation: the viewer link that wouldn't open**

Mei was following a Claude Managed Agents session and had just run this `ant` CLI command:

```bash
ant beta:sessions connect sesn_011CZkZAtmR3yMPDzynEDxu7 --web
```

**Mei:** My browser shows `ERR_FILE_NOT_FOUND` where the Claude Console's session viewer should be.

**Dan:** The latest `ant` version opens a redirect file in your temporary directory, and your browser probably can't read that directory. The URL in your terminal is still unspent, because that failure doesn't count as opening it. Paste it into the address bar. How long ago was it printed?

**Mei:** About five minutes.

**Dan:** Then it has expired. The limit is 2 minutes. Press Ctrl+C, run the command again with `--no-browser`, and paste the new URL yourself.

**Mei:** That worked. Can I send you the link?

**Dan:** It would fail for two reasons. The URL opens only once, and you've opened it. Also, the viewer comes from a server on `127.0.0.1` on your machine, which takes no connections from other machines.

**Mei:** What about a second tab, or a refresh?

**Dan:** Refreshing the tab you have is fine. Opening the viewer anywhere else takes another run of the command. Leave the terminal alone meanwhile, since the server lasts until you press Ctrl+C. You can send messages, interrupt the agent and answer tool approvals from that tab.

**Mei:** And if the new URL had failed too?

**Dan:** Ctrl+C, then run it without `--web` and work in the terminal view. You'd go straight to that step on a machine with no browser.